When you want a reusable worker in Claude Code, two questions come up: who can use it, and what is it able to do? The first is settled by where its file is stored, and the second by the YAML frontmatter in that file. This Markdown file is a subagent definition. Writing it by hand works, but so does asking Claude. For example, you can tell Claude to create a personal code-improver subagent in `~/.claude/agents/`, describe its job, and let Claude produce the file.